Before approving a pilot, a head of product operations wants to know which AI model sits behind the agents in his team's work management tool. The jobs he has in mind take several steps, and he needs the agents to handle them where the team already works.

The agents in Asana are called Asana AI Teammates. Asana's Claude Marketplace listing states that Claude powers them. The listing also gives the purpose: Claude is there so that agents can reason through multi-step work inside a team's workflows. That covers both of his concerns as Asana describes its product. The model is Claude, and the multi-step reasoning happens within the workflows the team runs in Asana.